Before the first call to Anthropic's authorization server, a developer of an irrigation-advice service decodes a sample token from her identity provider. It has an issuer, a subject, an audience and an expiry, but no issue time, and she typed the issuer address from memory.

Claude Platform OAuth (beta, so requirements may change) calls this JWT the client assertion and requires five claims: `iss`, `sub`, `aud`, `iat` and `exp`. She has to add `iat`, the time the provider issued the JWT. The `iss` value must be the provider's issuer URL exactly as registered through Workload Identity Federation. `exp` may fall no later than the issuer's maximum lifetime after `iat`, which is 1 hour by default. This payload lasts 300 seconds:

```json
{
  "iss": "https://idp.example.com",
  "sub": "workload:prod:claude-integration-backend",
  "aud": "https://auth.claude.com",
  "iat": 1791230000,
  "exp": 1791230300
}
```